Forwarding `ANTHROPIC_WORK_SECRET` into the sandbox is a required duty of any spawn script that starts Claude Managed Agents self-hosted sandboxes for sessions with memory stores. The variable carries the per-session `secret` to the SDK `EnvironmentWorker` (Python, TypeScript, Go). If the script leaves it out, the secret never reaches the worker, which logs `the work item carried no sessions token` and fails the work item. In Go, the error is `ErrSessionMemoryNoToken`.